**Two kinds of AI work at Epic, compared**

Seth Hain, SVP of R&D at the healthcare technology company Epic, spoke with Anthropic's Jonathan Dahlberg at "The Briefing: Enterprise Agents." Among the things he described were a staff team's use of Claude and a class of model that Epic was building itself. The table sets his two accounts side by side.

| | Shared Claude project | Medical event models |
|---|---|---|
| What it was | A Claude project shared by one team | AI trained specifically on real-world health records rather than general web text |
| Who built it | An Epic team working with customers on operationalizing access to care | Epic, internally |
| Status in Hain's account | Built and in use | Being built |
| What Hain reported | His status requests were answered with a link to a Claude conversation | Scaling laws applied as they do to natural language models |

The access-to-care team's goal was to make sure that patients get scheduled with the right specialist from the start. Its members used the shared project to talk through what was happening across each of their customers. Each time Hain asked for an update, the reply was a link to a Claude conversation that answered the question, and he characterized Claude there as "functioning as part of the team, not just as an assistant."

For the medical event models, the feature that Hain singled out was the training data: real-world health records in place of general web text. He said Epic was seeing scaling laws, the relationships between a model's scale and its performance, hold for these models in the same way they hold for natural language models.